**Building a non-coding agent on the Claude Agent SDK**

An agent built for business work, such as producing executive summaries for a CEO, runs on top of Claude Code's underlying system prompt, and parts of that prompt concentrate on software engineering. Developers who want more control outside of engineering tasks can have those parts left out. The Claude Agent SDK feature that alters the underlying prompt in this way is the output style, a markdown file stored in `.claude/output-styles/` that defines how the agent writes.